A property-management firm's tenant bot, built on the Claude API, has separate helpers for leases, parking permits, pool keys, noise complaints, move-out inspections and many other chores. Its developer wrote a keyword router that reads each tenant message, guesses which helpers apply, and attaches only those. The router misfires whenever someone writes "my spot got taken" without the word "parking."

The underlying goal is to find the right helper at the moment it is needed and bring it in then. On Claude Platform, that goal points to the tool search tool, whose job is to discover tools and load them on demand. The developer should look at tool search as the platform's own answer to this problem in place of the hand-written guesser, since discovering tools and loading them when called for is exactly the purpose of tool search.